Sisense MCP, the connector that links Claude to Sisense analytics, lists these tools among those it provides:

```
getDataSources
getDataSourceFields
getDataPreview
buildQuery
loadSkill
listPulses
```

They appear in the Claude marketplace listing alongside separate tools for widgets, charts and dashboards. The connector's stated abilities include discovering data sources, inspecting a model's fields, answering questions with queries that Sisense builds, and checking Pulses.